**Decision guide: which access do you need to disable a federation rule for a workspace?**

You have a workload identity federation rule that should stop being enabled for one workspace. In the Claude API, the Remove Federation Rule Workspace endpoint does this with `DELETE /v1/organizations/federation_rules/{federation_rule_id}/workspaces/{workspace_id}`. Two questions decide how you get access.

**First: what is the rule's `oauth_scope`?**

| The rule's `oauth_scope` | Route |
|---|---|
| `workspace:developer` | Call the endpoint with an OAuth token. |
| `workspace:inference` | Call the endpoint with an OAuth token. |
| Any other scope | You may need a Console session. |

**Second: which credential do you hold?**

- If you hold an OAuth access token with the `org:admin` scope, you have what the endpoint requires.
- If you hold only an Admin API key, get a token first, because such keys are not accepted for this call.
- If your OAuth token lacks `org:admin`, it does not meet the requirement, and you need one with that scope.

The required token comes from either of two places. Running `ant auth login --scope org:admin` produces one, and a workload identity federation rule can supply one too.

As an example, suppose a rule has the `oauth_scope` `workspace:inference` and the only credential at hand is an Admin API key. The rule's scope allows the API route, but the credential does not. The administrator runs `ant auth login --scope org:admin`, places the rule's ID and the workspace's ID in the two string path parameters `federation_rule_id` and `workspace_id`, and sends the DELETE with the token as the Bearer value in the `Authorization` header.